To combine records from a plant's separate systems into one dataset, a join needs identifiers that those systems should share. Six serve that role: part number, production work order number, sales order number, lot or batch number, asset ID, and supplier ID or vendor number. These are the six join keys defined in the join-keys reference of `data-consolidate`, the Claude for Manufacturing skill that produces the plugin's consolidated dataset.